**A support bot that gains ticket search only after sign-in**

A support application built on the Claude API knows all its tools up front, yet ticket search should appear only after the customer signs in. Editing `tools` at that point can invalidate thinking on models with preserved thinking. So the opening request lists everything and sets `defer_loading: true` on the tools meant for later. After sign-in, the application appends a system message whose content holds this block:

```json
{"type": "tool_addition", "tool": {"type": "tool_reference", "name": "search_tickets"}}
```

Taking a tool away again uses `tool_removal`. Both blocks are in beta, under `mid-conversation-tool-changes-2026-07-01` or `inline-tools-2026-09-15`.